**Q: So once my Claude artifact app is finished, I just send a link and skip deployment entirely?**

That's correct. Anthropic's July 25, 2025 article on Claude-powered artifacts says that once your app is ready, you can share it instantly through a link, with no deployment process needed. A Claude-powered artifact is an AI app that is built, hosted, and shared directly in the Claude app and that interacts with Claude through an API. People who use it authenticate with their existing Claude account, so neither you nor they have API keys to manage.